Trends on a plant dashboard need past records, which a skill in Anthropic's Claude for Manufacturing plugin reads with `query` or `list` on the relevant collection. New records are written against the dashboard URL, using `set` to overwrite a single record by its key or `batch` when there are several. All four are actions of the `ArtifactData` tool.